For an upgraded project, the Compliance API's Delete project (Claude Enterprise only) can reach chats indirectly. A chat in a classic claude.ai project, the kind that bundles chats, can continue in a session in the cloud. Upgrading that project to the new projects experience moves most of the owner's sessions in it to the new project, and deleting the new project can delete some of them. A chat that loses its session stays, and Get chat messages still returns its messages. It can stop taking new messages and lose content that only its session held. Delete chat removes it.